**Three organizations, one account, ZDR confirmed on the oldest. What's the status of the other two?**

Don't count them as covered unless your Anthropic account team has enabled it for each. Zero data retention (ZDR, meaning Legacy ZDR here) is enabled per organization and does not automatically extend to other organizations under the same account.

This per-organization rule holds on the Claude API, Claude Platform on AWS, and Claude Models on Google Cloud (Anthropic managed). On those platforms, the account team must turn ZDR on for every new organization, including any that you add later. Claude in Microsoft Foundry has its own Legacy ZDR guidance, which says where ZDR is enabled there.